A custom MCP Server is an option for any developer using the Model Context Protocol (MCP) with Claude. An MCP Server is a wrapper around an outside service that provides tools for it, and developers can create their own to wrap access to any service they need to integrate with. They are not limited to servers written by other people or to official implementations from service providers.